**Three organization-related reasons a page fetch returns an error**

An error result from page retrieval in Claude Managed Agents (beta header `managed-agents-2026-04-01`) can trace back to organization policy in three ways. The feature may be switched off by an administrator, in which case the session still continues. The URL may be excluded by the organization's allowed or blocked domains, which apply alongside the agent's own lists. Or a redirect may lead to a URL that fails either check. The organization side of these `web_fetch` rules is set on the Claude Console's Capabilities page.